**A Claude Code hook approves file edits, but the approval has no effect**

When a `PreToolUse` hook, which fires ahead of tool execution, returns `"allow"` for a file edit and Claude Code still treats the edit as though no hook existed, look at the current permission mode. In one mode, an edit is prompted, blocked, or approved exactly as it would be without the hook. That mode is plan mode. Two actions remove this restriction on hook approvals: approving the plan, or changing the session to a different permission mode.